**Where should credentials and MCP servers go on a Go SDK message thread: at creation, or on each Send?**

At creation, if you use a tool runner or might resume a stopped turn by hand. In the Anthropic Go SDK, a message thread (beta) is created with `client.Beta.Messages.NewThread(...)`, and that is where credentials and MCP servers belong in those two cases, not on individual calls.

Per-call values are short-lived. A resume reuses the params of the call that stopped, credentials included, for that one request only, and per-call values have to be passed again after any failed call or broken stream. A resume also has to keep using the same MCP servers. Setting them on the thread covers both runners from `thread.NewToolRunner(tools)` and manual resumes.